**Q: I opened a tabbed dialog in Claude Code and the list under the tabs ignores my keys. Is it frozen?**

Check the focus first. In a Claude Code tabbed dialog, keyboard focus sits either on the tab row or on the tab's content, and a list in the content responds to keys only while it has focus.

`Up` and `Down` move focus between the tab row and the content, so use them to get into the list, and use them again to return to the tabs. While the tab row has focus, Tab or Right (`tabs:next`) and Shift+Tab or Left (`tabs:previous`) switch tabs. Some dialogs, such as `/help` and `/sandbox`, accept those tab-switching keys from inside the content too.